A newly promoted engineering lead wants help keeping tabs on a database migration, and he wonders where to type his request and where the answer will show up.

With Claude Tag, project tracking happens in the Slack channel where the project already lives. The prompt is an ordinary Slack message, pasted into the project channel:

```text
@Claude where are we on the migration? What's blocked and on whom?
```

Claude then reads the channel history, along with any trackers connected to that channel, such as Linear, Jira, or Asana. It posts its progress and the final result in the thread of that message. The lead watches the thread for the answer. If the channel has no tracker connected, the digest draws from channel history only.